Sending a synchronous request to `POST /v1/messages` on Claude Platform on AWS requires the IAM action `CreateInference`, and submitting a batch to `POST /v1/messages/batches` requires `CreateBatchInference`. One AWS managed policy bundles both with `CancelBatchInference`, `DeleteBatchInference`, `CountTokens`, `CallWithBearerToken`, and the read wildcards `Get*` and `List*`. That policy is `AnthropicInferenceAccess`, the narrowest of the managed policies that is enough for running inference in either mode.